An e-bike fleet maintenance assistant bills fleet owners through Linked billing, a feature of the Claude Platform OAuth beta. Its developer reaches for the service identity already in production to pull usage figures, and wonders whether to tack on one more scope.

Neither step is right. The app's operator service account isn't meant for the Usage and Cost Analytics API: its federation rule grants `workspace:developer` by default, not `org:admin`. Adding `org:admin` to it is a mistake too, because that scope opens the entire Admin API to an account that otherwise checks and bills customers.

Give the usage job its own Admin API credential. Either of these works:

- an Admin API key
- an OAuth access token that carries the `org:admin` scope

The operator service account keeps its existing scope for status checks and the unlink endpoint.